# Comparing Places to Work After Dispatch

Dispatch did one particular job in Claude Cowork: during its limited beta, you messaged Claude from your phone and Claude worked on your computer. Now that it is retired, projects and Cowork in the cloud are the places to continue. Neither matches Dispatch feature for feature.

| | Projects (new version, beta) | Cowork in the cloud |
|---|---|---|
| Availability | Rolling out gradually | Not usable by organizations with the HIPAA configuration applied |
| Getting started | Start a project; you can message Claude from your phone | Start a task on the web, in Claude Desktop, or in Claude Mobile; each task is its own session |
| Using your computer | Connect a folder on the computer, then ask Claude to run a thread there | Tasks using local files, apps, or a browser need Claude Desktop open |
| Computer state | Awake and connected for work with its files | Claude keeps working with it off, except for tasks that use it |

**Reaching your computer from a phone in Cowork.** As you start a task in Claude Mobile, pick your computer under "Devices." Claude requests permission before it uses a folder. The computer has to be awake with Claude Desktop open. Team and Enterprise plans add a requirement: Computer access, also called Remote control, must be turned on for the organization.

**Claude Code users.** The retirement of Dispatch doesn't affect Remote Control for Claude Code.